**Help articles and user questions are embedded differently**

In a help-center search built on Voyage AI embeddings, the articles form the corpus and a user's question is the query. Both become vectors through the same Python method, `embed()`, yet each call declares which role its text plays.

```python
import voyageai

vo = voyageai.Client()
articles = ["Export a report from the Reports tab.", "Invite teammates under Settings."]
question = "How do I add a colleague?"

article_vecs = vo.embed(articles, model="voyage-4", input_type="document").embeddings
question_vec = vo.embed([question], model="voyage-4", input_type="query").embeddings[0]
```

The argument that marks the role is `input_type`, set to `"document"` for articles and `"query"` for the question.